On Monday mornings, Deshawn checks the advertising for a bakery, a gym and a law office, all clients of his two-person agency. His fear is a simple one: raising the gym's spending when the change was meant for the bakery.

The AdWhispr Ads & Marketing Agent plugin in the Claude marketplace includes an item for this work, `agency-multi-account`. According to its listing, it runs several clients' ad accounts from one chat. It shows every connected account, reviews each client's performance in turn, and applies approved changes account by account "without mixing them up." Deshawn can therefore view all three connected accounts in a single conversation, go through the bakery, the gym and the law office one after another, and have the changes he approves applied to each account separately.